**We've been planning a background job to renew the OAuth access tokens our Claude Managed Agents sessions use for MCP servers. Is that really on us to build?**

Not if you store them as `mcp_oauth` credentials. In a Managed Agents vault, the store where Anthropic manages credentials on your behalf, tokens of type `mcp_oauth` are refreshed automatically using the standard OAuth 2.0 `refresh_token` grant, the flow in which a refresh token is exchanged for a new access token. That renewal is the work your background job would have done. The credential is keyed by `mcp_server_url`, and its token is injected whenever the agent connects to an MCP server at that URL.